Every month, Tomás in people operations answers the same questions from recent hires: where the handbook lives, who handles laptops, what to do in week two. He keeps a checklist in a spreadsheet, but newcomers message him anyway.

A developer on his team is going through the Agent SDK workshop (anthropics/agent-sdk-workshop), and one of its suggested agents matches this problem. The Onboarding buddy helps new hires find docs, people and next steps, which are the three things Tomás keeps being asked about.

The workshop maps the Onboarding buddy to three tool categories, `knowledge`, `schedule` and `memory`, and to a single sub-agent, `researcher`. It belongs to the group of ideas that work with the workshop's existing tool library, so the developer can assemble it without adding a new tool.